**`anthropic::CallError` in the Claude API Rust SDK**

`anthropic::CallError` is the error that code matches on when a call in the Claude API Rust SDK fails. Its variants include `CallError::Api` for an API error and `CallError::Timeout` for a timeout. An API error also has a `kind()` method, which can be compared with values such as `ApiErrorKind::RateLimit`. Branch on the variant and on `kind()`, and never on the error's message text. Two example match arms:

```rust
Err(CallError::Api(error)) if error.kind() == ApiErrorKind::RateLimit => {
    eprintln!("Rate limited: {error}");
}
Err(CallError::Timeout(error)) => eprintln!("Timed out: {error}"),
```